**`client.messages.create` called twice for pre-warming (Anthropic Python SDK)**

`client.messages.create` serves as both the warm-up and the real call in the Claude prompt cache pre-warming pattern. `model` and `system` are identical in each; only `max_tokens` and the user message change.

```python
import anthropic

client = anthropic.Anthropic()

SYSTEM_PROMPT = [
    {
        "type": "text",
        "text": "You are an expert software engineer...",
        "cache_control": {"type": "ephemeral"},
    }
]

client.messages.create(
    model="claude-opus-5-6",
    max_tokens=0,
    system=SYSTEM_PROMPT,
    messages=[{"role": "user", "content": "warmup"}],
)

response = client.messages.create(
    model="claude-opus-5-6",
    max_tokens=1024,
    system=SYSTEM_PROMPT,
    messages=[{"role": "user", "content": "How do I implement a binary search tree?"}],
)
```

The first call writes the marked system block to the cache and produces no output, and the second reads that prefix.